"Effort-only" describes a `role: "system"` message in the Claude Messages API that has empty content and does nothing except set the effort level. Nothing is rendered at its position. Whereas a system message carrying content cannot open `messages` and must follow specific turns, an effort-only message may come first or follow any turn. One ordering limit remains: it goes after everything already sent. If it sits beside a content-carrying system message, the stricter rules cover both. Mid-conversation system messages are supported on select models.